`GET /v1/skills/{skill_id}/versions/{version}/content` is the skill version download endpoint for Agent Skills, the folders of instructions, scripts, and resources that extend Claude. Its path takes a skill ID and a version. Microsoft Foundry does not support this endpoint. Foundry has a further condition as well: Skills are offered there only on Hosted on Anthropic deployments.